`set_messages_params()` in the Claude Python SDK's tool runner (beta) changes request parameters, such as `max_tokens`, from inside the loop. It doesn't take over message history: the runner still appends the assistant message and tool result automatically. In this example, a lambda receives the current parameters and returns a copy with `max_tokens` set to 2048.

```python
for message in runner:
    runner.set_messages_params(lambda params: {**params, "max_tokens": 2048})
```